**Validate Plugin Marketplace Repository and Archive (Claude API)**

Validate Plugin Marketplace Repository and Validate Plugin Marketplace Archive both check whether a plugin marketplace would synchronize into claude.ai. Neither one connects or stores the marketplace. The repository endpoint is for a marketplace held in a public GitHub repository. The archive endpoint is for a marketplace uploaded as a `.zip` of the marketplace directory.

```
POST /v1/organizations/plugin_marketplaces/validate_repository
POST /v1/organizations/plugin_marketplaces/validate_archive
```